# Troubleshooting MCP Apps in Claude: lost state, clipped menus, missing tokens

MCP Apps are interactive interfaces that Claude shows within a conversation. These three problems trace back to how the host loads, contains, and styles them.

## The user's changes are gone when the app reappears

**Cause:** each time an MCP App loads again, it starts from your HTML.

**Fix:** store on your server anything that you need to keep. If a user checks off items in a list and those checks matter later, save them server-side instead of holding them only in the page.

## A dropdown is cut off or awkward on a phone

**Cause:** menus conflict with the host container. Dropdowns, context menus, and popover panels can be clipped by container boundaries or create z-index conflicts with the host UI. They are also harder to use on mobile.

**Fix:** switch to a control whose options are visible, such as segmented buttons, toggle chips, or inline tabs.

## `color-ring-disabled` isn't among the host's variables

**Cause:** the ring family of color tokens is smaller than the others. `color-background-*`, `color-text-*`, and `color-border-*` each have ten variants: `primary`, `secondary`, `tertiary`, `inverse`, `ghost`, `info`, `danger`, `success`, `warning`, and `disabled`. Rings have seven, with no tertiary, ghost, or disabled variant.

**Fix:** choose one of the ring tokens that exist:

- `color-ring-primary`
- `color-ring-secondary`
- `color-ring-inverse`
- `color-ring-info`
- `color-ring-danger`
- `color-ring-success`
- `color-ring-warning`

For a disabled element, the available tokens are `color-background-disabled`, `color-text-disabled`, and `color-border-disabled`.